While Claude is working, Claude Code's spinner line cycles through brief feature tips, and it does so by default. If you would like a spinner with no tips, switch off **Show tips** in `/config` or write `"spinnerTipsEnabled": false` in a user, project, local or managed settings file. The switch covers all tips. Any of your own, defined with the `spinnerTipsOverride` setting, disappear together with the built-in ones, so `spinnerTipsEnabled` has to stay at its default of `true` for custom tips to show.